The alumni office at a university keeps a spreadsheet of notable graduates with columns for present job, earlier jobs, degrees and abilities. An administrator fills it in through manual searches and wants to know whether an existing agent example collects the same categories.

The Resume Generator demo for the Claude Agent SDK does. While researching a person with `WebSearch`, it gathers four kinds of information: current role, past experience, education and skills. It delivers them as a professional 1-page resume in a `.docx` file, created by a generated JavaScript script that uses the `docx` library. The demo is in the `resume-generator` directory of the anthropics/claude-agent-sdk-demos repository. She can try it on one graduate by running `npm install`, then `npm start "Person Name"` with that graduate's name.